Setting `User-Agent` is a tip, not an authentication step, for integrations that call the Claude Code Analytics API, Anthropic's Admin API endpoint for daily Claude Code metrics. The header names the app, gives its version and adds its URL, which helps Anthropic understand usage patterns. The suggested form looks like this:

```text
User-Agent: YourApp/1.0.0 (https://example.com)
```